Claude Tag is Anthropic's hosted Slack app, and it takes care of hosting, credentials, customization, governance and billing, the parts a team would otherwise build. The alternative is a Slack bot built on the Claude API. Such a bot is software the team writes and hosts on its own: it calls the API with the team's key, holds its own Slack tokens, and has whatever tools and memory the team codes into it.